Two surveyors at a mapping company each worked in a Claude session in October 2026 and filed it under a project only afterward. One surveyor's early usage appears under her project in the cost report. The other's, filed under an upgraded project, sits in the rows with no project.

The project ID explains the gap. In Claude usage and cost reports (beta, header `analytics-usage-cost-2026-08-24`), usage that had no project when it occurred and dates from before December 15, 2026 (UTC) can be listed under the project that its session had when the data was last calculated. That happens only if the project's ID starts with `claude_proj_`. With any other form, such as the `chan_` ID that upgrading a classic project creates, the usage is in the rows with no project.

To confirm, check the prefix of each project's ID and compare it with the rows from `group_by[]=claude_project_id`.